Some companies run several Claude organizations linked under one parent and want a plugin inventory across them. A key limited to `read:plugins` or `write:plugins` cannot provide this, since it works only in its organization of origin. The Claude Enterprise Plugins API supports such reads, for each linked organization that has access to the API, through a key created for all linked organizations with `read:org_audit` or `read:compliance_org_data`.